SDK tracing is the Anthropic SDK's OpenTelemetry feature, and its role in Managed Agents is to trace the requests that your own code sends. Events sent to a session are a typical case. What happens within the session is reported by a separate feature, API tracing, which covers the session and the agent's work in it. SDK tracing lists Managed Agents as available on the Claude API, Claude Platform on AWS, and Claude Models on Google Cloud (Anthropic managed), for all models.